A university librarian is writing an orientation handout about the campus Claude accounts. As a shortcut, she plans to link Anthropic's Consumer Terms of Service and Privacy Policy and state that these cover everything students do.

That statement would be wrong for Claude for Education, because the answer depends on Anthropic's role. Anthropic's Privacy Policy describes how Anthropic collects, uses and shares personal information when it acts as a data controller in providing the Claude services to the university. Where Anthropic acts as the data processor, the Anthropic Consumer Terms of Service and Privacy Policy do not apply to use of the Claude for Education plan. Her handout should keep both halves of that distinction and add that the agreement between Anthropic and the university governs use of the account.